The Playground plugin, which creates single-file interactive HTML explorers, has a README that states when it should be used. The trigger is a user asking for an interactive playground, an explorer, or a visual tool for a topic. According to the README, this applies especially when the input space is large, visual, or structural and hard to express as plain text. The plugin is in Anthropic's claude-plugins-official repository.